MCP Registry aggregators, services that gather server listings from the MCP Registry, SHOULD use four rules when comparing two versions of a published MCP server. In the listed order:

1. A version marked "latest" is treated as later.
2. Two valid semantic versions are compared by semantic versioning rules.
3. Two versions that are both non-semantic are compared by published timestamp.
4. A valid semantic version is treated as later than a non-semantic one.

These rules are recommendations rather than requirements. The registry is in preview, and breaking changes or data resets may happen before general availability.